**Browser use under zero data retention**

The browser use tool (`browser_toolset_20260801`) qualifies for zero data retention (ZDR), with restrictions that apply to Covered Models. It is a client-side tool, so Anthropic doesn't run the browser actions. What your application returns to Claude, namely screenshots, page text and tab state, is treated as API request content. That content is handled under the standard retention policy, or under your ZDR arrangement if you have one.